An engineering manager, Leila, is preparing access for two people. An analyst only needs to look at charts and logs through Claude Code, while a senior engineer has to change alarms. She wants to know what each must have and which permission level to grant.

The Grafana (self-hosted) plugin for Claude Code has two requirements: Docker and a Grafana service account token. Docker is needed because the plugin runs the official `grafana/mcp-grafana` image locally. The role determines what is possible. The Viewer role provides read access, which is enough for the analyst. The Editor role enables write operations, so the senior engineer needs Editor to create an alert rule or patch a dashboard from Claude Code.